**What questions should I ask to pick between Claude Code's parallel options?**

Three. Start with who coordinates: Claude within one conversation means subagents, you handing off independent tasks means agent view (research preview), Claude supervising a group means agent teams (experimental, disabled by default), and a script holding the plan means dynamic workflows.

Next, do workers need to talk? Teammates message each other directly, subagents report to the conversation that spawned them, and agent view sessions report only to you, though cross-session messaging can carry findings between sessions you run.

Last, do tasks touch the same files? If so, isolate subagents and your own sessions in worktrees, which are separate git checkouts. Agent teams lack that isolation, so assign each teammate different files.